A computer science student builds a study-group app on her phone just by describing it, then wonders what produced the login screen and the data storage behind it.

In Vibecode, the answer is Claude Code. Anthropic's case study says Vibecode runs Claude Code programmatically under the hood, meaning that Vibecode's own software invokes it, and that it serves as the complete engine behind the app-building experience.

The case study lists four jobs that it handles:

- React Native/Expo code generation with production-ready front-end code
- Backend creation for APIs, databases, and authentication
- Multi-file code orchestration across complex project architectures
- Tool-based workflows optimized for mobile interaction

What the student sees is a polished interface. Users describe what they want in plain language, and Claude translates that into working mobile applications.